After spending months tightening permissions, an IT manager at a school district is asked why he still needs a budget for recording what his agents do. Anthropic's Zero Trust guide for AI agents separates the two jobs. Access controls prevent unauthorized actions, while observability reveals what actually happened. Without comprehensive logging and audit trails, the guide says, an organization cannot verify that its access controls worked as intended, cannot investigate incidents, and cannot demonstrate compliance. The guide also sets a bar for what the records should hold: effective observability captures not just what agents did, but why they did it and who authorized it. It covers this through action logging, which records individual actions, and traceability, which links those actions back to their triggering event.